**Decision guide: Admin or Owner for a new administrator in Claude Team or Enterprise**

Admin and Owner are two of the built-in roles on Claude Team and Enterprise plans. Choose between them by listing what the person has to do.

**Admin is enough when the job is membership upkeep.** Admins can invite new members, remove members and cancel invitations. Owners and the Primary Owner can do these things too, while Users cannot.

**Owner is needed when the person decides who has authority.** An Admin cannot invite or remove other Admins or Owners and cannot modify roles. Those actions belong to Owners and the Primary Owner.

**Owner is needed when the person switches features on.** Enabling native integrations, custom integrations, capabilities and public projects is limited to Owners and the Primary Owner. Neither Users nor Admins can enable them.

**Owner is needed for Enterprise security settings.** On the Enterprise plan only, Owners and the Primary Owner manage SSO (single sign-on) and authentication, request audit logs, manage data retention controls and manage feedback settings. Admins and Users have none of these permissions.

Two typical cases show the split. An office coordinator who adds new hires and removes people who leave fits the Admin role. An IT lead on an Enterprise plan who sets up SSO and turns on integrations needs the Owner role, and an existing Owner or the Primary Owner has to grant it, because an Admin cannot.